`ErrorData::internal_error` is the `rmcp` constructor that the example Rust weather server for the Model Context Protocol (MCP) uses to report a serialization failure. If `serde_json::to_value` cannot convert the tool's structured content (the JSON sent alongside its text), `map_err` turns the error into an `ErrorData` with a message and `None` as the second argument. The `?` operator then returns it as an `Err`.

```rust
let value = serde_json::to_value(structured).map_err(|e| {
    ErrorData::internal_error(format!("failed to serialize structured content: {e}"), None)
})?;
```